**The `mcp_server_created` activity**

`mcp_server_created` is logged in the Compliance API's Activity Feed when a connector is added to a Claude Enterprise organization in either of two ways: an Enterprise Admin API key's approval of a request (through the beta Connectors API) adds it, or an owner adds it in claude.ai. Adding the connector is how an owner approves a member's request, and that approval normally records only this activity.